Suppose the model queues 80 subtasks in a single Workflow call while running Anthropic's Python orchestration mode example, which fans Claude API work out to parallel subagents. The call is within the limit of 200 per call, yet no more than 10 subagents execute at any moment. Two constants produce this result: `MAX_CONCURRENT` (10) governs simultaneous execution and `MAX_TOTAL_SUBTASKS` (200) governs how much one call may queue. The PHP port runs subagents sequentially and disregards `MAX_CONCURRENT`.